With a `capp_` ID already in hand, a Python program can fetch that particular Claude Tag Bundle (a named set of access for Claude in Slack channels and workspaces) instead of listing every Bundle in the organization. It sends the ID to the `retrieve` method of the beta Claude Tag API, which is restricted to Claude Enterprise organizations:

```python
client = anthropic.Anthropic()

bundle_id = "capp_011CZkZjLP1cWxj5EtMmdgbq"
bundle = client.beta.organization.claude_tag.bundles.retrieve(bundle_id)

print(bundle.display_name)
```